"Why was it rejected?" a product manager at a travel agency asks Claude in Slack, after a lookup against the bookings API fails. Claude can only report that the request didn't go through, and rephrasing the question gets nothing more.

The agency reaches its APIs through a Claude Tag authorization server connection, where a JWT bearer grant carrying Claude's identity token goes to the agency's own OAuth 2.0 server in exchange for an access token. When that server refuses the grant, its own error is the reason, and Claude sees only that the request failed. Any non-`2xx` status counts as a refusal, such as `400` with `{"error": "invalid_grant"}`. Only the `error` code is read, and `error_description` is never shown to anyone. The team running the server should log refusal reasons on their side and look there.